**Case study: one environment per workshop, created from Ruby (Claude Managed Agents)**

A training company runs coding workshops that are booked through its Ruby application. Each booking needs a Managed Agents environment named after the workshop, and the names aren't known in advance. This is programmatic provisioning, the situation that in-code creation is meant for; definitions known ahead of time are better kept in version-controlled files and synced with the CLI command `ant apply`.

The company's provisioning job holds one particular API key, read from its own configuration, that must be used for these calls. That makes it a proper use of the `api_key:` keyword, which is reserved for injecting a specific key. Developers running the application locally call `Anthropic::Client.new` with no arguments and let the environment supply credentials, with no key hardcoded.

```ruby
require "anthropic"

def provision_environment(workshop_name, key)
  client = Anthropic::Client.new(api_key: key)
  environment = client.beta.environments.create(
    name: workshop_name,
    config: {
      type: "cloud",
      networking: {
        type: "limited",
        allow_package_managers: true,
        allow_mcp_servers: true
      }
    }
  )
  environment.id
end
```

The `config` hash selects a cloud environment through `type: "cloud"`. Inside it, `networking` is a hash of its own with the `"limited"` type and two boolean flags. The method returns `environment.id`, a string starting with `env_`, which the job saves on the booking record.

The agent, which carries the model, prompt and tools, is handled differently. All workshops share one, so `client.beta.agents.create` ran a single time during setup. When a participant clicks "start", the request handler only calls `client.beta.sessions.create` with the stored agent ID and the booking's environment ID. Production code keeps agent creation out of the request path.